Sofia, a mobile app developer, often steps away from her desk while a team of agents works in Claude Code, and one of them keeps stopping to ask permission. She also scrolls through long command lists looking for the right one, and she copies file names out of the Desktop terminal by hand.

Claude Code 2.1.336 added something for each of these. An in-process agent teammate's permission prompt can now be answered from Remote Control, so she can respond there. The command lists in `/help` gained search, so she can look a command up:

```
/help
```

Claude Code Desktop's terminal also gained clickable file names and labelled links. That last addition applies on macOS and Linux, so it works on her Mac.